Design drift costs least when found before a pull request merges. Claude Cowork can check twice each weekday, say at 10am and 4pm, looking at open PRs labeled "ui" and new screens, running a saved `/drift-review` skill, and drafting a PR comment or #design-system post for approval. This is a scheduled task, created by asking Claude or through Scheduled in the sidebar. If it reads a local folder, the computer has to stay on and awake, and the Claude desktop app must remain open.